**Q: We once bought a platform for one feature and the vendor dropped it. Does Claude's commercial-legal SaaS review look for protection against that?**

It has a category for it. The saas-msa-review skill in Anthropic's claude-for-legal repository notes that SaaS vendors change their product, which is usually fine, but sometimes they deprecate the thing you bought. Its service changes and deprecation check compares three elements with your team's playbook. Material adverse changes come first: whether you have a right to terminate on material degradation, get notice only, or the vendor is unrestricted. Next is the deprecation notice period for features the team relies on. Finally there is feature parity on replacement, meaning whether the replacement sits in the same price tier or a higher one.